# Questions from Edge and Brave users of Claude Code's Chrome integration

Claude Code works with the Claude in Chrome extension (1.0.36 or later) in Microsoft Edge, Brave, and other Chromium-based browsers, on Pro, Max, Ultra, Team, or Enterprise plans with a `/login` sign-in.

**Can one prompt span several websites?**
Yes. Claude moves across tabs to complete multi-site workflows, such as finding tomorrow's meetings on your calendar, visiting each external attendee's company website, and noting what the company does.

**The Edge connection keeps failing. Which file should I check?**
After reconnecting and restarting, confirm that the native messaging host configuration, `com.anthropic.claude_code_browser_extension.json`, exists. Edge uses `~/Library/Application Support/Microsoft Edge/NativeMessagingHosts/` on macOS and `~/.config/microsoft-edge/NativeMessagingHosts/` on Linux. On Windows, inspect `HKCU\Software\Microsoft\Edge\NativeMessagingHosts\` in the Windows Registry.

**Does Brave use a different file?**
The file is the same, but Brave reads it from a directory carrying its own name, as other Chromium browsers do. On macOS that is `~/Library/Application Support/BraveSoftware/Brave-Browser/NativeMessagingHosts/`. Windows gives each browser a separate registry key, such as `HKCU\Software\BraveSoftware\Brave-Browser\NativeMessagingHosts\`.

**I switched config directories and no connect tab appeared. Why?**
Claude Code shows that tab only when it installs the host file for the first time. A rewrite in a later session, after changing builds or config directories for example, doesn't bring it back.

**Claude Code warns that it ignored `CLAUDE_CODE_ENABLE_CFC` in this project's settings. Must I act?**
No, you can carry on. To get browser tools immediately, exit and relaunch with `claude --chrome`. To have them in future sessions, turn Chrome on by default through `/chrome`, which increases context usage. To silence the warning without browser tools, delete the `CLAUDE_CODE_ENABLE_CFC` line from the project's settings file.